An internal auditor at a logistics firm has been asked to review what has been happening in the company's Anthropic account. She does not want screenshots collected by hand. She wants a request that a script can send and that returns the recorded events.

Anthropic's Compliance API has an endpoint for this, named "Query compliance activities". It is an HTTP GET request to this path:

```
GET /v1/compliance/activities
```

The endpoint lists compliance activities for the authenticated tenant, meaning the tenant that the request is authenticated as. That scope matters to her review: the list she gets back covers that tenant's activities. She asks the firm's engineer to authenticate as the company's tenant and send a GET to `/v1/compliance/activities`, and she works from the activities that the call lists.